**Permission evaluation for tool calls in Claude Managed Agents**

A tool in a Managed Agents session can have a `permission_policy`, and a tool call carries the outcome of its permission check in the field `evaluated_permission`. The policy is what you configured. The evaluated permission is what happened to one particular call.

Two routes lead to the value `ask`. A tool set to `permission_policy: { type: 'always_ask' }` produces it. A tool set to `{ type: 'auto' }` produces it when the server reached no determination about the call. On either route the tool-use event, which is one of `agent.tool_use`, `agent.mcp_tool_use` or `agent.custom_tool_use`, arrives with `evaluated_permission === 'ask'`. The session then goes idle until the client supplies a decision in a `user.tool_confirmation` event.

Async tools alter the waiting. With them, only the call in question is held for confirmation, and the idle event might never be emitted. A client that reacts to the tool-use event itself handles both cases.

The `auto` policy can also end in a refusal by the server. Such a call shows `evaluated_permission === 'deny'`, and `evaluation.evaluated_permission.reason_code` holds `'high_risk'` or `'indeterminate'`. Nobody is asked about it. The agent receives an error tool result, the session continues running, and a `user.tool_confirmation` sent for that call is rejected with a 400.

These outcomes explain the recommended test in client code: check `evaluated_permission === 'ask'` on the event instead of consulting the configured policy. That one comparison catches `always_ask` calls together with undecided `auto` calls, and it leaves out the calls that the server has already denied.